Adobe for Creativity is a plugin listed in the Claude marketplace. It brings together tools from Adobe Creative Cloud that cover four kinds of work: images, vectors, design, and video. The one-line description on its marketplace listing reads, "Brings together Adobe Creative Cloud tools for images, vectors, design, and video." Example tasks on the same listing include headshot editing, video resizing and batch photo edits.